**Writing a logger for Claude API context editing. Do the thinking and tool clearing entries share one schema?**

Only partly, so branch on `type`. Context editing is in beta (header `context-management-2025-06-27`), and it reports its work in the response array `context_management.applied_edits`. Both entry kinds carry `cleared_input_tokens`, but the count field differs. Thinking block clearing, `clear_thinking_20251015`, gives `cleared_thinking_turns`. Tool result clearing, `clear_tool_uses_20250919`, gives `cleared_tool_uses`.

An `applied_edits` array with both strategies looks like this:

```json
[
  {
    "type": "clear_thinking_20251015",
    "cleared_thinking_turns": 3,
    "cleared_input_tokens": 15000
  },
  {
    "type": "clear_tool_uses_20250919",
    "cleared_tool_uses": 8,
    "cleared_input_tokens": 50000
  }
]
```

The first entry records 3 thinking turns and 15,000 input tokens cleared, and the second records 8 tool uses and 50,000 input tokens.